Middleware and a custom HTTP client work together on one Anthropic SDK client. Middleware is code that runs around each request, and its "before" part is whatever precedes the call to the next handler. The HTTP client, custom or not, gets the request only after every middleware's "before" part has run. In this Python example, `custom_client` is your own HTTP client, and the print still runs ahead of it:

```python
from anthropic import Anthropic


def logging_middleware(request, call_next):
    print(f"-> {request.method} {request.url}")
    return call_next(request)


client = Anthropic(http_client=custom_client, middleware=[logging_middleware])
```